Say a Ruby script asks the Claude API several questions about the same long document and the developer wants the cached prompt to live for an hour. The change is one extra key in the `cache_control` hash, the marker that enables prompt caching on a block. In the Anthropic Ruby SDK, `type: "ephemeral"` stays as it is, and the added key is `ttl: "1h"`.

```ruby
one_hour = { type: "ephemeral", ttl: "1h" }

message = client.messages.create(
  model: :"claude-opus-5-6",
  max_tokens: 16000,
  system_: [{ type: "text", text: long_document, cache_control: one_hour }],
  messages: [{ role: "user", content: "Who are the main authors?" }]
)
```